Explaining electric vehicle coverage, addressing insurance needs unique to electric vehicles, fielding follow-ups on a quote or on insurance details, and sharing source links when appropriate all fall in one group of work for Claude in Anthropic's car insurance chatbot example. That group is the product information task. A warm welcome, plus general facts about the company and the interaction, belongs to a different task, which is called greeting and general guidance.